**A new hire who can't find anything**

On her first day at a logistics company, Rosa hears that the team has shared custom instructions for Claude, called skills, but she cannot tell what each is for or who maintains it. Her manager wants to fix that.

Anthropic's November 19, 2025 article "How to create Skills: Key steps, limitations, and examples" lists five best practices for teams of every size. Document the business purpose of each skill. Assign clear ownership for maintenance and updates. Create onboarding materials that show new team members how to implement shared skills. Track which skills deliver the most value, so that maintenance effort can be prioritized. Use consistent naming conventions, so that skills are easy to find.

Enterprise customers can also work with Anthropic's customer success team to explore additional deployment options and governance frameworks.